By Monday, Nadia owes a retail client a section on how big the opportunity is, a view of four rivals, and a digest of a customer survey. She usually builds such slides by hand from older decks.

Claude for PowerPoint, generally available on Pro, Max, Team, and Enterprise plans, produces this kind of consulting section and summary inside PowerPoint. With the client template applied, Nadia can send prompts like these:

* "Build a market sizing section with TAM, SAM, SOM slides."
* "Create a competitive landscape slide comparing 4 players."
* "Summarize these survey results."

One condition applies before anything goes out. The add-in is not recommended for final client deliverables without human review, so Nadia or a colleague has to read through the slides before the client receives them.